Two colleagues at a bike-share operator use Claude to draft station-outage notices from the terminal. One works in bash, the other in fish. Both want the shell to finish commands for them, and neither knows where the needed file should go.

Anthropic's `ant` CLI for the Claude API generates completion scripts through `ant @completion`, followed by the shell's name. The output is redirected into a file, and the location differs by shell. The bash user writes it to `/etc/bash_completion.d/ant`:

```bash
ant @completion bash > /etc/bash_completion.d/ant
```

The fish user writes it under her home directory, to `~/.config/fish/completions/ant.fish`:

```bash
ant @completion fish > ~/.config/fish/completions/ant.fish
```

The bash file carries the plain name `ant`, while the fish file ends in `.fish`. Scripts for zsh and PowerShell come from the same command, should a third colleague join with another shell.